**The `zoom` member tool**

`zoom` is a member tool of the Claude API computer use toolset `computer_toolset_20260801`. Its input is `region: [x0, y0, x1, y1]`, giving the top-left and bottom-right corners of the area to inspect. The application captures only that area at full resolution and returns an image scaled to fit within its usual screenshot dimensions, preserving the aspect ratio.

```json
{
  "type": "tool_use",
  "id": "toolu_01Kf7k2WpB4zQx6sC9dR3hTf",
  "name": "zoom",
  "toolset_name": "computer",
  "input": { "region": [100, 200, 400, 350] }
}
```